**Trial and error is my only way to find valid `thinking.type` values. Is there better?**

*Each time we add a Claude model, I fire test requests with different thinking types and note which ones fail. It feels silly.*

Ask the Models API instead. It reports the thinking type values that a model accepts in this field:

```text
capabilities.thinking.types
```

Read it before you build the `thinking` field of a Claude API request. The check is also a useful step when debugging. For example, the 400 error `adaptive thinking is not supported on this model` comes from a model that has only extended thinking, which is deprecated, and the field shows what you can send in its place.